**Q: Suppose an Anthropic employee wants to join a nonprofit board or do some consulting. My understanding is that Claude screens the request but a lawyer makes the call. Have I got that right?**

You have. As Anthropic described it in December 2025, the employee fills out the legal team's Outside Business Activity Request Form with their department, manager and a description of the proposed activity. Claude analyzes the submission against the conflict-of-interest (COI) policy framework, asks for more information if it needs to, and sends a recommendation to lawyers via Slack for approval. Mark Pike of Anthropic's legal team said that lawyers previously had to interview employees with a bit of back-and-forth to work out the details and possible conflicts.